**Which org settings should I check before setting up Claude Science in Cowork, given that we don't use Chat and Cowork unified?**

As an Owner on a Team or Enterprise plan, start by confirming that Cowork is on. Two more settings may show up for your organization, and if they do, both must be enabled: **Local tasks**, under **Organization settings > Capabilities**, and **Allow local MCP servers**, under **Organization settings > Connectors**. The second one reaches beyond Claude Science (beta), because it also permits members to run local servers that they add on their own. A device policy can override that setting too. This route isn't open to organizations with HIPAA compliance enabled or a customer-managed encryption key for only some workspaces.